A data-cleaning service is about to move its self-hosted Claude Managed Agents install on Kubernetes to tighter network limits. The operator wants to know what the command-running pods will probe on boot, so that firewall log entries don't come as a surprise.

These probes are the sandbox startup checks: a sandbox doesn't start if it can connect to an address that should be blocked. With `egress.mode` set to `closed` or `gateway`, the internet test uses `1.1.1.1` and `2606:4700:4700::1111`, on TCP ports 53, 80 and 443. Cluster DNS, meaning the servers in the pod's `/etc/resolv.conf`, is tested on TCP port 53 in `closed` mode only.

A single address can be tried by hand from a running sandbox pod in which no session has run a command:

```bash
kubectl -n cma exec <pod-name> -c worker -- nc -z -w 3 <address> <port> && echo reachable
```

Output of `reachable` means the check would fail.